**From nested JSON to a spreadsheet**

Lucas's manager wants Claude API usage in a file she can open in a spreadsheet, and Lucas has been pasting values out of raw JSON by hand. Anthropic's Usage & Cost Admin API returns time buckets that each hold a `results` list, possibly across several pages. The Claude Cookbook's Python export flattens every result of every bucket on all pages into a list of row dicts, then writes them with `csv.DictWriter`. It takes the column names from the first row, and it writes the file only if `rows` is non-empty. With no data, it suggests a longer date range or checking for recent API usage. Below, `buckets` holds the `usage_report/messages` buckets from all pages.

```python
import csv

rows = [
    {"date": b["starting_at"][:10], "model": r.get("model", ""),
     "output_tokens": r.get("output_tokens", 0)}
    for b in buckets for r in b["results"]
]
if rows:
    with open("usage_data.csv", "w", newline="") as csvfile:
        writer = csv.DictWriter(csvfile, fieldnames=rows[0].keys())
        writer.writeheader()
        writer.writerows(rows)
else:
    print("Try increasing days_back or check if you have recent API usage")
```